**Allow "Skip all approvals" mode** is a setting for Claude Team and Enterprise organizations, found in **Organization settings > Capabilities**. Turning it off stops users from choosing **Skip all approvals** for scheduled tasks and for the built-in browser, which is the browser in the side panel of the Claude desktop app.